Mei inherited an observability setup from a colleague who left, and she can't find the token that the trace collector expects. She hopes to copy it out of the configuration that the colleague registered with the Claude API.

That won't work. A telemetry destination, the Claude API's record of an OpenTelemetry collector endpoint, treats header values as write-only. The `TelemetryDestination` object has a `header_names` array with the names of the registered request headers, and no value is ever returned. For a destination registered with an `authorization` header, she would see:

```json
{
  "header_names": [
    "authorization"
  ]
}
```

This tells Mei which header goes out with every delivery, but the token has to come from somewhere other than the Claude API. Values travel in one direction only, through the `headers` map, for example in the body of `POST /v1/organizations/telemetry_destinations`.